Two checks decide whether a credential can read an organization's evaluated security controls through the Compliance API on Claude Platform. First comes reach: a single-organization key may name only its own organization in the request, whereas a parent-organization key may name any of the linked ones. Second comes permission, granted by either the `read:org_audit` scope or the `read:compliance_org_data` scope. A Compliance Access Key that passes both checks can call `GET /v1/compliance/organizations/{organization_id}/security_posture`, the Security posture results endpoint.